**A style guide to share and a search to offload**

Priya maintains a payments backend and has two chores for Claude Code. She wants her team's API conventions at hand whenever they matter, and she wants a sweep through many files to find uses of an old endpoint.

These chores call for different features. The conventions belong in a skill, which is reusable content (instructions, knowledge or a workflow) that can be loaded into any context. Skills suit reference material and workflows you invoke. The sweep belongs to a subagent, an isolated worker with its own context that runs apart from the main conversation and hands back only a summary. Subagents suit tasks that read many files, parallel work and specialized workers.

Priya writes the conventions as a skill, which is a markdown file, and has Claude route the endpoint search through a subagent.